Looking for a Zoom API endpoint that will "join a user to a meeting" is a common mistake, according to the Zoom plugin for Claude in Anthropic's knowledge-work-plugins GitHub repository. A related request, "Join meeting via API", appears among the plugin's examples of high-frequency confusion between meeting links and embedded meetings. Both the warning and the example come from its use-case guide on meeting links versus embedding, which compares the REST `join_url` with the Meeting SDK.